**Why a Claude Code session was allowed to use a proxy profile**

A session can gain access to an agent proxy profile through a rule that attached the profile to its Slack channel ("bundle_attach_rule") or through a binding that covers it, for instance to its organization or agent ("profile_binding"). If both apply, the binding is reported. Anthropic's Compliance API gives this answer, or "unspecified", in `grant_source` on `ccr_agent_proxy_anthropic_oidc_token_minted` events. Only the Claude Tag mint broker's reports (`issuance_path` of `broker_report`) carry it, events older than the field lack it, and consumers should tolerate new values appearing later.